**`limits.max_model_request_bytes`**

`limits.max_model_request_bytes` is a setting of the self-hosted Claude Managed Agents server that caps the bytes of messages in one model call. The default is `67108864`, which is 64 MiB, and the environment variable is `CMA_LIMITS__MAX_MODEL_REQUEST_BYTES`. When messages are too large, images and PDFs are dropped first, and summarizing follows. If the messages still don't fit after both steps, the session ends. Raise the limit only when the server calls a model gateway that accepts larger calls.